Two enthusiastic teams at an insurance company want to try an AI desktop agent, and the program manager sponsoring them must tell her director which task to test first, how the trial will be judged, and how long a full rollout could take. Anthropic's guide to deploying Claude Cowork across the enterprise, announced in April 2026, addresses all three points. Claude Cowork brings the agent capability of Claude Code to the desktop for non-developers. The guide explains how to choose a first use case and how to structure a pilot evaluation. It also gives a six-month roadmap for moving from champion teams to organization-wide deployment. Her two teams can fill the champion role at the start, the pilot advice covers the trial, and the roadmap supplies a six-month plan for her director to review.